A moderation verdict can come from deterministic code even when a model does the reading. In one such design, a rule engine written as a pure function makes the decision at runtime, working on typed fields extracted from each submission and on a validated, versioned ruleset compiled from the policy's prose at authoring time. Claude handles only those two preparatory jobs, as the extractor and the compiler. This is the architecture of "Content policy enforcement with Claude", the content moderation cookbook in Anthropic's claude-cookbooks repository.